The **Egress** section of the in-app configuration window in Claude Desktop on third-party (3P) works out the firewall allowlist from the settings currently in place. It can export the result as a text file to hand to a firewall team. If the exported list and Anthropic's published host tables disagree, follow the exported list for the app version that produced it. The export isn't always complete, though, so extra hosts, such as those a credential helper script calls, still have to be added where they apply.